A game studio's build engineer, Mei, has a server that forwards messages into Claude Code, and now she wants Claude to answer back and approval prompts to reach her remotely. In a Claude Code channel (an MCP server that pushes events into a session), both are declared in the `Server` constructor from the TypeScript package `@modelcontextprotocol/sdk`:

```ts
const mcp = new Server(
  { name: 'webhook', version: '0.0.1' },
  {
    capabilities: {
      experimental: {
        'claude/channel': {},
        'claude/channel/permission': {},
      },
      tools: {},
    },
    instructions: '...',
  },
)
await mcp.connect(new StdioServerTransport())
```

`claude/channel` registers the notification listener, `claude/channel/permission` opts in to permission relay, and `tools` lets Claude discover the reply tool. The connection runs over stdio. Mei should declare the permission capability only if her channel authenticates senders, since anyone able to reply can approve or deny tool use. Channels are in research preview, and Team and Enterprise organizations must explicitly enable them.